A student building his first Windows program with embedded Zoom meetings has all the pieces but is unsure of their sequence. He asks whether to sign in before or after wiring up callbacks, and when joining can happen.

The Zoom plugin's Meeting SDK Windows runbook, in Anthropic's knowledge-work-plugins repository, sets out the lifecycle order to confirm:

1. Initialize the SDK and register event handlers.
2. Authenticate the SDK session/token.
3. Join or start the meeting or webinar with role-appropriate credentials.
4. Handle in-meeting events and network/media state updates.

For the student, handler registration belongs in the first step, together with initialization and ahead of authentication. Joining or starting comes third, using credentials that fit the user's role. He compares his code against these four steps before debugging anything deeper.